Two product codes in Yusuf's spreadsheet export look identical on screen, yet his import script says they differ. He suspects that a character he can't see came along when the text was pasted, and he has been retyping values by hand to get past it.

Claude Code can make such characters visible. Setting `CLAUDE_CODE_SHOW_HIDDEN_CHARACTERS` to `1` shows invisible characters in Claude's replies and in command output as codes such as `<U+200B>`. Setting it to `0` leaves them invisible. The variable requires Claude Code v2.1.326 or later.

On Windows PowerShell, Yusuf sets it before launching:

```powershell
$env:CLAUDE_CODE_SHOW_HIDDEN_CHARACTERS = "1"
claude
```

He then asks Claude to print the two rows and checks the command output for a code in angle brackets. A variable set this way lasts for that terminal session.